**Case study: a refused sign-in and the alternative flag**

Hana, an admin of a Claude Console organization, wanted an `org:admin` access token, which lets the `ant` CLI and the SDK manage the organization. In a shell set aside for administration, she began with `ant profile list`. The asterisk sat beside `default`, so she noted that name for later. She unset `ANTHROPIC_API_KEY` and ran `ant auth login --profile admin --admin`, which failed:

```text
This organization doesn't allow signing in without an API key
```

The `--admin` flag asks for `org:admin` on top of the scopes that a sign-in already requests. For this particular error, the fix is to rerun the commands with `--scope "org:admin"` where `--admin` was:

```bash
unset ANTHROPIC_API_KEY
ant auth login --profile admin --scope "org:admin"
export ANTHROPIC_AUTH_TOKEN=$(ant auth print-credentials \
  --profile admin --access-token)
```

This time the sign-in went through. The trade-off is that a token obtained this way can manage the organization but has no ability to call Claude.

That limit mattered an hour later, when Hana wanted to go back to sending messages from the same terminal. The sign-in had made `admin` the active profile, so she first restored the one she had noted:

```bash
ant profile activate default
unset ANTHROPIC_AUTH_TOKEN
```

Because she normally works with `ANTHROPIC_API_KEY`, she set that variable again. Closing the shell would have undone the two environment changes as well. Switching profiles left the `admin` profile's credential on disk, and she kept it there because she expected to need it for her next admin session.